The `oncall-setup` skill in Anthropic's oncall-kit has Claude sort a team's connections into seven capability slots, so that no vendor is named elsewhere in the kit:

- `metrics`: dashboards and time-series.
- `logs`: a searchable log store.
- `pager`: paging and incident history.
- `code`: the repo host, with PRs, diffs, CODEOWNERS and deploy history.
- `alert-channels`: Slack channels where alerts and incident chatter land.
- `incidents`: where incident records live.
- `deploys`: the deploy or release feed, if separate from `code`.